A developer porting an agent from Claude Opus 4.8 to Claude Opus 5.6 might want the model to know how many tokens the whole agentic loop may use. The same wish can come up for agents leaving Claude Opus 4.7, 4.6, 4.5, or 4.1, and for all five starting models the recommended feature to try is the same. It is called a task budget, it is in beta, and it needs the `task-budgets-2026-03-13` beta header.